**Q: Does the Claude Code Migration Kit ship real tooling, or only prompts? And can I check the tooling against known outputs?**

It ships scripts, and they come with expected outputs. The `scripts/` directory of the Claude Code Migration Kit has dependency mappers for Python, JS/TS and C headers, along with three other tools:

- the queue runner, `scripts/queue_runner.mjs`, whose queue is every manifest entry with no output file on disk yet
- the manifest builder, `scripts/make_manifest.py`, which generates `migration/manifest.tsv` from the dependency map's order
- the build daemon, `scripts/build_daemon.sh`, which reruns the build when the tree changes

For checking, look in `fixtures/`, which holds test trees and expected outputs for every script.